The advisor and the orchestrator are two-model Claude architectures, and they are the only two shapes Anthropic measured in which two models can beat one. In the advisor shape, a cheaper executor runs the loop and consults a frontier model on hard decisions. In the orchestrator shape, a frontier model plans and delegates bulk work to cheaper workers. Adopting either one is an architecture change and has to be validated as such.